**Q: I teach intro programming, and I'd want to know how my class is doing. Does Maieutic show instructors anything?**

It has a live dashboard for instructors. Maieutic, the IDE that earned Paula Vásquez-Henríquez third place in the Built with Opus 4.7 hackathon, shows one row per student with a one-sentence cognitive summary, such as "written the spec three times, still hasn't considered empty input". A teacher can click on an individual student to monitor that student's specific interactions with Claude. Claude also analyzes the full cohort to identify and surface misunderstandings shared across the whole class, so that instructors can close the gap.